After connecting GitLab, Chiara, a developer-experience lead, looks through her organization's plugin library and finds nothing for GitLab. She holds off on announcing the setup, assuming that a required piece is missing.

Nothing is blocking her. Claude Tag's GitLab connector, which holds the personal access token of Claude's dedicated GitLab account, works without a plugin. The GitLab plugin is an addition: it tells Claude how to call the GitLab API and adds ready-made workflows. If an organization's plugin library includes one, an admin adds it where GitLab applies.

Chiara can test the connector as it stands. In a channel where GitLab applies, she asks Claude to list the open issues in one of her GitLab projects, and Claude returns them without prompting for credentials. If a GitLab plugin later appears in the library, she can attach it in the same places.